`skillScanningAllowedFingerprints`, `projectMessagingEnabled` and `allowManagedHooksOnly` are managed configuration keys that Claude Desktop added in v20.24353.0 (2027-01-05). `skillScanningAllowedFingerprints` is an array of strings that allows skills and plugins that failed the security scan. `projectMessagingEnabled` is a boolean that allows projects to message each other, and `allowManagedHooksOnly` is a boolean that allows managed hooks only. In JSON configuration, all three keep their MDM (mobile device management) names and sit under `workspace`:

```json
{
  "workspace": {
    "skillScanningAllowedFingerprints": ["<string>"],
    "projectMessagingEnabled": "<boolean>",
    "allowManagedHooksOnly": "<boolean>"
  }
}
```